"Building a PowerPoint with Claude" is a tutorial on Claude Academy. It is a video, 4 minutes long, that walks through the basics of Claude for PowerPoint, the product for building and editing presentations without leaving the PowerPoint app. Three topics are covered: creating a new deck from a prompt, editing slide content, and keeping everything on-brand from the start.